A student wants the smallest manifest she can write for a first Claude Code plugin and has been calling the project "My Test Runner". According to the plugin-structure skill in Anthropic's claude-plugins-official repository, the manifest at `.claude-plugin/plugin.json` has a single required field, `name`:

```json
{
  "name": "test-runner"
}
```

Her working title fails the requirements for that field. The name must be in kebab-case, meaning lowercase with hyphens, and it may contain no spaces or special characters. It must also be unique across installed plugins, so she should pick a value that none of the other installed plugins already has. The skill gives `code-review-assistant`, `test-runner` and `api-docs` as examples of names in the right form.